**I set up a prompt-type hook on `SessionStart` and Claude Code tells me to "use a command-type hook instead". Is my install broken?**

Your install is fine, and the message is deliberate. Claude Code 2.1.142 (May 14, 2026) improved its hook configuration errors so that this setup produced a clear explanation. The "use a command-type hook instead" error appeared when a prompt-type or agent-type hook was configured for any of these events:

- `SessionStart`
- `Setup`
- `SubagentStart`

Rewrite your `SessionStart` hook as a command-type hook. Switching it to an agent-type hook won't help, because that type triggers the same error on those three events.